**Where requests with a customer's token run**

When your product calls the Claude API with a linked customer's own access token under the Linked billing beta, the request runs in a single workspace that belongs to your organization. You have to choose this workspace for any new OAuth app, including one whose back end bills only with the operator service account's credential. It is called the app's default workspace, and its setting name is `connection_token_workspace_id`.